The synthesize-research skill, found in Anthropic's product-management plugin, sets a standard for the recommendations that come out of user research: they should be specific enough to act on. It shows the standard with a pair of examples. "Improve onboarding" fails, because it is not actionable. "Add a progress indicator to the setup flow" passes as an actionable recommendation.